**Q: How can I tell whether the Claude API is actually getting spans through to my OpenTelemetry collector?**

Check `delivery_health.traces` on the telemetry destination (Claude API, beta). That object reports the most recent results of span deliveries in three fields: `last_error`, `last_error_at` and `last_success_at`. With placeholder values it looks like this:

```json
"delivery_health": {
  "traces": {
    "last_error": "last_error",
    "last_error_at": "2019-12-27T18:11:19.117Z",
    "last_success_at": "2019-12-27T18:11:19.117Z"
  }
}
```

Don't use the destination's `updated_at` for this, because changes to `delivery_health` don't affect it. The `state` field separately tells you whether the destination is enabled or disabled.